`Trusted devices now required — run /remote-control to start a new session` is a Claude Code message about Remote Control, the feature that lets you continue a local session from claude.ai/code or the Claude mobile app. It means your Remote Control session began without the Trusted Devices requirement, and that requirement now applies to you. The session on your machine does not end: it keeps running without Remote Control.